On his first day with a new client, an agency analyst has only the name of the client's shopping app. Before he can report on its reviews or its search rankings, he has to locate the app in the store and begin following it.

That first step belongs to the `search` skill and the `/search` command in the AppFollow AI Toolkit plugin, listed in the Claude marketplace. They find an app on the App Store or Google Play via the AppFollow MCP, the Model Context Protocol connection to AppFollow, and start tracking it in AppFollow. They then hand structured app references to the plugin's report skills, `feedback-analysis` and `keyword-tracking`. The analyst runs `/search` first, and the reference it produces identifies the app for the feedback report and the keyword tracking that follow.